"The virtual machine can already write to our bucket, so why add another secret?" asks a developer at an indie game studio whose agent runs playtest-analysis scripts. The studio hosts Claude Managed Agents itself on Docker Compose and plans to turn on the Files API, a preview feature on self-hosted servers that stays off until a file store (a bucket or, for servers on one host, a directory) is provided.

The shortcut is unsafe. With a bucket on Docker Compose, the bucket needs its own credential. Code running in a session could take the host's cloud role, and with that role it could reach every file in the store.

The developer should pass the server a credential for the bucket instead of relying on the host's role, and give only this deployment access to the store.